A developer at a small travel agency is adapting the email-agent demo from Anthropic's claude-agent-sdk-demos repository. His listener, a TypeScript script that reacts to incoming mail, stars booking emails correctly, yet its alerts never reach the screen and no error appears. He created the manager like this:

```typescript
const manager = new ListenersManager(emailApi);
```

The `ListenersManager` constructor takes two arguments: an injected EmailAPI instance and an optional notification callback. The email operations go to the first argument, which explains why starring works. Alerts go to the second. When no callback is passed, a listener's `context.notify()` call does nothing.

The fix is to supply a function that delivers each notification. The demo's email sync service passes one that sends it to all connected WebSocket clients:

```typescript
this.listenersManager = new ListenersManager(
  this.emailApi,
  (notification) => this.broadcastNotification(notification)
);
```